**Recognizing refusals and repository errors in Managed Agents sessions**

When a Managed Agents session stops on a refusal, PHP code can see it in the session idle event, which gained a refusal stop reason and a `stop_details` field on 2026-09-30. Errors that concern a repository became distinguishable on that date too, through repository error types among the session errors. The Anthropic PHP SDK introduced both changes in version 0.53.0.